`setMcpServers(servers)` on the TypeScript Agent SDK's `Query` object replaces the MCP servers that this method manages. That scope covers two groups: servers added through `setMcpServers()` itself and in-process SDK servers. The argument is a record that maps server names to `McpServerConfig` values. The promise resolves with an `McpSetServersResult`, which names the servers that were added, the servers that were removed, and any errors.

```typescript
setMcpServers(servers: Record<string, McpServerConfig>): Promise<McpSetServersResult>;
```